**How to wait for a Claude message batch and print its answers in C#**

These steps use the Anthropic C# SDK and assume that `client` is an `AnthropicClient` and that `batch` is the object returned when a batch was submitted to the Message Batches API.

**Step 1: poll until processing is over.** The batch object has a `ProcessingStatus` property. Keep looping for as long as its value is something other than "ended". On each pass, pause and then replace the variable with a fresh copy from `Retrieve`, so that the loop condition tests the newest status. A 60-second pause is used here as an example.

```csharp
while (batch.ProcessingStatus != "ended")
{
    await Task.Delay(TimeSpan.FromSeconds(60));
    batch = await client.Messages.Batches.Retrieve(batch.ID);
}
```

**Step 2: enumerate the results.** Pass the batch ID to `ResultsStreaming` and walk the sequence with `await foreach`. Every item gives you `CustomID`, the label of the request, and `Result`, its outcome.

**Step 3: pull the text out of the successes.** Call `TryPickSucceeded` on the result. When it returns true, the out variable holds the message, and its content blocks can be unwrapped with `Select(b => b.Value)` and narrowed with `OfType<TextBlock>()`. Both of those calls need `using System.Linq;` at the top of the file.

```csharp
await foreach (var item in client.Messages.Batches.ResultsStreaming(batch.ID))
{
    if (item.Result.TryPickSucceeded(out var ok))
    {
        foreach (var text in ok.Message.Content.Select(b => b.Value).OfType<TextBlock>())
        {
            Console.WriteLine($"{item.CustomID}: {text.Text}");
        }
    }
}
```

Each `TextBlock` exposes its words through `Text`, so this prints one line per text block, prefixed with the request's label.